Console Admin API keys on Claude Platform receive access to the beta Safety Cases API, part of the Compliance API, according to when they were created. A key has the access only if the API was available to the organization at the moment of creation. A key made before that point never gains it, even after the API becomes available. Keys that belong to a test organization don't get the access either.